**Two sets of refusal instructions disagree: which one holds?**

A developer's refusal handler was written from the Claude API's general refusals and fallback rules, and now one step conflicts with the guidance for resumable turns. The deciding question is whether the request enables Resumable Messages, which is in beta. If it does, and the response stopped with `refusal` or the request uses server-side fallback, the general rule gives way on that point. The handler should follow the refusal rules specific to Resumable Messages.